**Design note: reading resource IDs from delete responses in the Anthropic Python SDK**

*Background.* Across four December 2026 releases, the Anthropic Python SDK deprecated the generic `id` field of delete responses in favor of fields named after the deleted resource.

- Version 2.21.0 (2026-12-14) added `skill_id`, `message_batch_id` and similar fields, and added `telemetry_destination_id` to the telemetry destination delete response. It treated webhooks the same way: event data gained named IDs such as `session_id`, and `data.id` was deprecated.
- Version 2.22.0 (2026-12-16) went further for telemetry destinations. It added them outside beta and removed the deprecated fields from the beta resource, so a delete response has `telemetry_destination_id` instead of `id`. The beta resource took the same fields as the generally available API, stopped sending a beta value by default, and placed `last_error`, `last_error_at` and `last_success_at` under `delivery_health.traces` rather than directly under `delivery_health`.
- Version 2.23.0 (2026-12-18) extended the named fields to Claude Tag delete responses.
- Version 2.24.0 (2026-12-21) extended them to more delete responses.

*Decision.* Our admin tool reads the resource-named field after each delete that provides one, and its webhook handler reads named IDs rather than `data.id`.

*Admin API keys.* The tool offers no delete action for these keys. Version 2.21.0 added reading, updating, deleting and listing Admin API keys, along with a `key_type` field and filters by type and principal on the API key list, but 2.24.0 removed the endpoint that deletes them.

*Claude Tag Bundles.* The tool's Bundle screens depend on two releases: 2.21.0 brought read-only repositories, and 2.25.0 (2026-12-22) brought creating and renaming Bundles, plus Bundle credentials and domains.